To tell one kind of event from another, the author of a fitness-plan builder in Go wrote a chain of `if` checks that guessed from which fields were empty. The chain breaks easily and nobody can read it.

Claude Managed Agents events have a cleaner route in the Anthropic Go SDK. The value from `stream.Current()` is a union covering all session events, and its `AsAny()` method yields the concrete event. A Go type switch on that result gives each case a typed `event` variable with the right fields.

```go
// stream comes from client.Beta.Sessions.Events.StreamEvents
for stream.Next() {
    current := stream.Current()
    switch event := current.AsAny().(type) {
    case anthropic.BetaManagedAgentsAgentMessageEvent:
        for _, block := range event.Content {
            fmt.Print(block.Text)
        }
    case anthropic.BetaManagedAgentsAgentToolUseEvent:
        fmt.Printf("\n[Using tool: %s]\n", event.Name)
    }
}
```

Cases for idle, error and terminated session events go in the same switch.